About 60 for New York, 1 for Michigan, and 13 to 18 for each of the other states listed from Texas through Minnesota: these are the values in a column headed "PDFs". Beside each count sit a done-or-not checkbox, the state's abbreviation, the index URL that was discovered, and a note on how the state publishes Medicaid policy, including whether curl (a command-line HTTP client) succeeds or a browser is required. The table is `state-policy/STATES.md`, the state Medicaid policy checklist in the fraud-detection skill of Anthropic's healthcare plugin (anthropics/healthcare on GitHub).